`extractFromBunfs()` and `pathToClaudeCodeExecutable` work together to run the TypeScript Agent SDK inside an executable built with `bun build --compile`. This version targets macOS on Apple Silicon. The first import embeds the Claude Code binary as a file asset, `extractFromBunfs()` gives it a real path, and `query()` receives that path in its options.

```typescript
import binPath from "@anthropic-ai/claude-agent-sdk-darwin-arm64/claude" with { type: "file" };
import { extractFromBunfs } from "@anthropic-ai/claude-agent-sdk/extract";
import { query } from "@anthropic-ai/claude-agent-sdk";

const cliPath = extractFromBunfs(binPath);

for await (const message of query({
  prompt: "Hello",
  options: { pathToClaudeCodeExecutable: cliPath },
})) {
  console.log(message);
}
```